**The volume with my temp folder is packed and I have nothing there I'm willing to delete. Can Claude Code use a different disk?**

Yes. Claude Code writes each Bash and PowerShell command's output to a file under its temporary directory, and the environment variable `CLAUDE_CODE_TMPDIR` lets you choose that directory. Set it to a directory on a volume that has room, restart Claude Code, and then have Claude run the failed command again.

This works in place of freeing space, inodes, or disk quota. It applies to results starting `Disk full:`, `Disk quota used up:`, or `Nearly out of inodes:`, and to `The command was not started: this computer's disk is full (ENOSPC)`.